**Q: I've been avoiding `--strict-mcp-config` in Claude Code because it wipes the MCP servers I define inline in my `--agents` definitions. Is that still true?**

That behavior was changed in Claude Code 2.1.153 on May 28, 2026. The release stopped `--strict-mcp-config` from stripping inline `mcpServers` out of explicitly passed agent definitions. "Explicitly passed" covers two routes: the `--agents` command-line flag and the SDK `agents` option. MCP (Model Context Protocol) servers written inside those definitions were kept even with the strict flag on.

The same release also made blocking easier to notice. When a subagent's MCP server was blocked, Claude Code 2.1.153 surfaced a visible warning about it.